# Starting fresh in Claude Code without losing the old thread

Grace has finished fixing a login bug and wants to start on an unrelated export feature. She usually quits Claude Code and relaunches it to get a blank slate, then struggles to find the earlier discussion.

The `/clear [name]` command starts a new conversation with empty context. The optional name labels the previous conversation, the one she's leaving, in the `/resume` picker:

```
/clear login-bug-fix
```

`/reset` and `/new` are aliases for the same command.

The old conversation can still be recovered. Grace can resume it with `/resume`, where it appears under her label. While she is in the same Claude Code process, she can also restore it from the rewind menu's previous-session entry.

If she wanted to free up context while continuing the same conversation, `/compact` would be the right command instead.